An eighth-grade team lead has just received a tiered plan for an argument lesson and wants to know what evidence to pull from her files to improve it. She also wonders how likely that evidence is to overturn the plan.

For grades 6–12, the ELA reference of Anthropic's `k12-lesson-differentiation` skill tells Claude to ask for exit ticket results or writing samples that show where inference or argument structure breaks down. An exit ticket is a short end-of-lesson check of readiness. The reference notes that formative data at these grades usually confirms the default assumption, which is that below-level students have vocabulary and background knowledge gaps, rather than inverting it. This differs from K–5, where the reference says that finding a decoding gap versus a comprehension gap changes the entire scaffold approach.